Every time Tomás has a question about the books, he exports a file from the ledger, saves it, and uploads it to Claude. A connector removes that routine. It gives Claude access to a tool his finance team already uses, such as the ledger, so Claude looks up the numbers it needs without anyone exporting and uploading them first. The recommended order is to connect the ledger first and then the place where the team stores its workbooks and templates. Inside each connected tool Claude works through Tomás's own account, which means it has the same access he does. The data he can reach in the ledger is the data Claude can reach there on his behalf.